**Computer use in the background on macOS**

Computer use in Claude Code changed in version 2.1.340 (December 8, 2026) to work in the background on macOS 15 or later. The purpose was to let the user keep using the Mac in the meantime. Anyone who prefers the earlier behavior can go back by opening `/config` and changing the option "How Claude uses the apps you allow".